**Q: I figured the Omni Analytics plugin for Claude was basically a question box: I ask about the business, it answers, and that's it. Is that all it does?**

No, asking business questions is only one of four kinds of work that the Omni Analytics plugin's listing describes. You can also explore the content your team has already built, create new dashboards and custom apps, and set up schedules and routines. The tool list reflects that range. Next to `askOmni` and `runQuery` it includes `searchContent`, `getFolder`, `patchApp`, `putApp` and `publishDraft`. The listing adds that every workflow built in Claude draws on the same governed data.